**Microsoft 365 in the productivity plugin**

Microsoft 365 is the included server for three of the connector categories in the productivity plugin of anthropics/knowledge-work-plugins. Those categories, with the placeholders that plugin files use to stand for the connected tool, are email (`~~email`), calendar (`~~calendar`) and office suite (`~~office suite`). For each of the three, the plugin's CONNECTORS.md shows only a dash in the "Other options" column, listing no alternative products.